A parcel-tracking chatbot built on the Claude API answers "Where is my order?" with three sentences about what it is going to check before it gives the status. The developer strips those sentences with string matching, but customers still wait while they are written.

The fix belongs in the prompt. When the prompt specifies the output shape, meaning the exact form that the answer should take, Claude stops narrating its way to the answer. An example makes the shape clearest:

```
Reply in exactly this form:
Status: Out for delivery
Expected: Tuesday afternoon
Next step: None needed
```

Claude writes output tokens one at a time, so the narration that is never written comes off the time to finish. Deleting text afterwards saves none of that time. The developer validates the new shape on an eval of real tracking questions, since a shape can also drop content the task needs.